**Does HIPAA eligibility cover tunneled MCP connections on Claude Platform?**

HIPAA eligibility is one of the data handling items recorded for connecting Claude to privately hosted Model Context Protocol (MCP) servers through a tunnel, and the answer is no. MCP tunnels, the research preview feature on Claude Platform that provides such connections, fall outside HIPAA eligibility. The endpoint named for this status is `/v1/tunnels` on the Claude API.